Client features are one part of the data layer of the Model Context Protocol (MCP), the JSON-RPC 2.0 based protocol that defines messages between clients and servers. They enable an MCP server, the program that provides context, to elicit input from the user. The data layer lists them alongside discovery, server features and utility features.